**Decision guide: the Cookbook Checklist in anthropics/claude-cookbooks**

The pull request template of the GitHub repository anthropics/claude-cookbooks includes a section titled "Cookbook Checklist (if applicable)". The questions below help a contributor decide how to handle it.

*Does the checklist apply to my change?* It is meant for new cookbooks and for significant updates to existing ones.

*What do I have to confirm if it applies?* There are five items. The cookbook's title is clear and descriptive. A problem statement or a description of the use case is included. The code carries good comments and is easy to follow. Expected outputs or results are included. An entry has been added to `registry.yaml`.

*Which way should I add the registry entry?* The template accepts two routes. One is to run `/add-registry <notebook-path>`, giving the path of the notebook. The other is to add the entry to `registry.yaml` by hand.

*What if I am not sure about a requirement?* Open an issue first. The template asks contributors with doubts about any requirement to discuss them in an issue before they submit the pull request.

*What can happen if I skip the guidelines?* A pull request that does not follow them, or that gives too little detail, may be closed. The template explains that this helps keep the cookbooks high-quality and useful for the community.